**Q: As I read it, the fraud-detection skill's state Medicaid crawl never downloads the policy PDFs itself. Have I got that right, and what else is off limits?**

You have it right. `state-policy/CRAWL.md`, in the fraud-detection skill of Anthropic's healthcare plugin (anthropics/healthcare), sets three limits. First, don't download the PDFs in the loop, since that is the job of the script `fetch-reference.js` once the state configs exist. Second, don't try states that require login or registration for their manuals; Claude notes "login-gated" and moves on. Third, don't spend more than 5 minutes per state. If a state's site is a maze, Claude captures the index URL plus a note and moves on.